**Why Claude Code fetches a changelog at startup**

After an update, the first interactive Claude Code session finds that its cached changelog doesn't cover the running version, so it downloads the changelog feed in the background while starting. The same feed supplies the `/release-notes` command. Cloud sessions and non-interactive sessions don't make this request at all. In proxy logs, the fetch shows up as traffic to `raw.githubusercontent.com`.